A genealogy service locates surname columns in census scans with a standard-resolution-tier Claude model, then double-checks with a high-resolution-tier model. For one 1075×1520 scan the two sets of boxes disagree, and the comparison script flags every column as a mismatch.

The two models are measuring in different coordinate spaces. The scan costs 2,145 visual tokens, counted as `⌈width / 28⌉ × ⌈height / 28⌉`. That exceeds the standard tier's budget of 1,568 tokens, so the standard-tier model resizes the scan to 924×1307 and answers in those pixels. The high-resolution tier's budget is 4,784 tokens, so that model leaves this scan at its original size, and its coordinates map directly onto the 1075×1520 file.

To compare fairly, the script should rescale the standard-tier boxes from 924×1307 to 1075×1520 and leave the high-resolution-tier boxes for this scan untouched.